**Searching for an official name that doesn't exist**

Lena, a technical writer, was setting up a docs search tool for Claude Code and paused at the word `claude-code-docs` in the command. She worried that a shorter label would break the connection and went looking for the required identifier.

No identifier is required. The server name given to `claude mcp add` is one you make up. An MCP server supplies Claude Code with extra tools through the Model Context Protocol, and the same server works identically under either name below:

```bash
claude mcp add --transport http claude-code-docs https://code.claude.com/docs/mcp
claude mcp add --transport http docs https://code.claude.com/docs/mcp
```

Lena needs only one of the two commands. Claude Code uses her chosen name to label the server's tools in Claude's output and to identify the server in commands such as `claude mcp remove`. If she picks `docs`, she later removes it with `claude mcp remove docs`.